**`generate_embedding` applied to the user query**

`generate_embedding`, the Python function that embeds document chunks in the Claude Academy course "Claude with Google Cloud's Vertex AI", also embeds the user's question in step four of the course's RAG (retrieval-augmented generation) flow. An embedding is a numerical vector capturing meaning, and the query has to be converted into the same embedding space as the stored documents.

```python
user_embedding = generate_embedding("What did the software engineering dept do last year?")
```